The finance partner for an engineering division keeps hearing that AI coding tools pay for themselves. Before approving a larger budget, he wants evidence from real companies and he wants to know who funded the research.

One study fits his question. IDC examined how four enterprises use Claude Code across the software development life cycle, the full path by which software is planned, built, tested and shipped, and what value those companies have realized. Anthropic shares the findings in a piece titled "Understanding the business value of Claude Code."

Two details help him weigh it. The study was sponsored by Anthropic, the company that makes Claude Code, and it covers four enterprises. He can read it as a close look at a small number of customers, conducted by IDC with Anthropic's sponsorship, and cite it in his budget memo on those terms.